After seeing a crisis support banner in Claude, a person may wonder whether the responder on the other end can read the chat that came before. The responder cannot. Messages, account details and all other information about someone's Claude use are out of reach for helpline staff and for Koko's digital safety plan alike. Those interactions stay with Anthropic, which does not pass them to either resource.